**Q: Trying `--teleport` in Claude Code on my work account, I get "Remote Control may not be available for this organization". I assumed my login was stale, so I keep signing in again. Am I missing a step?**

Signing in again addresses a different problem. `/login` is the remedy for `Remote Control session expired` and `Access denied`. The message `Remote Control may not be available for this organization` means that an Owner has not enabled cloud sessions for your organization, so an Owner is the person to ask.

The wording names Remote Control even though the missing piece is cloud sessions. That happens because `--teleport` connects through the Remote Control session infrastructure that cloud sessions use, and its errors borrow that vocabulary.